**Four response categories compared by their key elements**

Anthropic's Legal Productivity Plugin contains the `/legal-response` skill, which lists key template elements for each category of legal inquiry. The table sets four categories side by side.

| Category | Identifying reference | Substance | Timing | Other elements |
|---|---|---|---|---|
| Privacy inquiry | Organization's privacy notice | Specific answers based on current practices | None listed | Links to relevant privacy documentation; privacy team contact information |
| Vendor legal question | Applicable agreement | Specific response to the vendor's question | Next steps and timeline | Any required caveats or limitations |
| Subpoena / legal process | Case reference and jurisdiction | Specific objections, if any; preservation confirmation | Timeline for compliance | Privilege log reference, if applicable |
| Insurance notification | Policy number and coverage period | Description of the matter or incident | Timeline of events | Requested coverage confirmation |

Each list begins with a reference that identifies what the reply concerns. The timelines differ in kind: a vendor reply pairs its timeline with next steps, a subpoena reply addresses when compliance will happen, and an insurance notice recounts the sequence of events.

The vendor elements serve five sub-categories, namely contract status inquiry responses, amendment request responses, compliance certification requests, audit request responses and insurance certificate requests. The insurance elements serve three: initial claim notification, supplemental information and reservation of rights response. An insurance certificate request therefore belongs to the vendor category, not to insurance notifications.

The subpoena row carries a caution of its own. The skill says such responses almost always require individualized counsel review, so a template there is only a starting framework.